**Porting a tool from the Messages API to an agent**

Code written for Claude's Messages API puts a tool's definition in the request's `tools` and returns outcomes in `tool_result` blocks. Moving that tool to Managed Agents changes where it is declared and how its calls show up. The declaration now lives on the agent, with `type` set to `"custom"`. Each call that Claude makes to the tool is delivered as an event, and the event to handle is `agent.custom_tool_use`.